**Getting enough failures to learn from**

Spotting why a Claude-powered app loses points on an eval takes a handful to a couple dozen failing transcripts. When iterating on the app round by round (hill-climbing), a developer who has too few failures to study should draw more cases at random, and should not collect the lowest scorers by hand. Attention can still go to the failures among the drawn cases. The group being enlarged here is the train slice, the part of the eval that the transcript-reading analyzer is allowed to open.